A handler that tracks vaults being created, archived or deleted through the Claude API's webhooks (beta) reads the `data` object of each `BetaWebhookEvent` payload. It finds the affected vault in `vault_id` and the organization and workspace in `organization_id` and `workspace_id`. A fourth ID field, `id`, is present but deprecated, so `vault_id` is the one to rely on. The kind of change is given by `data.type`: creation is `vault.created`, archiving is `vault.archived`, and deletion is `vault.deleted`.